Menti is a plugin for Claude from Mentimeter, listed in the Claude marketplace at claude.com/marketplace/plugins/menti. Once added to Claude, it is used to make Mentimeter presentations. The listing carries the tagline "Make Mentimeter presentations" and an "Add to Claude" button, and Mentimeter states there that the plugin lets users "Create interactive presentations for free with Menti."